The `messages` resource of the Anthropic Python SDK has two entry points for streaming a Claude API response. The first, `client.messages.stream()`, is the recommended helper; it accumulates state as the response comes in and exposes `text_stream` and `get_final_message()`. The second is the low-level form, `client.messages.create()` called with `stream=True`. It hands back a raw event iterator, uses less memory and performs no final-message accumulation. The helper is the usual choice, and the low-level call suits code that needs nothing beyond the events.